**Old habit: I read `response.content[0].text` and move on. Now that my Python app uses tools plus thinking, what should replace it?**

Replace it with a loop that checks each block's type. When a Claude API request combines thinking and tools, the response's `content` array can hold `thinking`, `tool_use` and `text` blocks, and each kind has different fields. Given a `response` from Anthropic's Python SDK:

```python
for block in response.content:
    match block.type:
        case "thinking":
            print(f"Thinking: {block.thinking}")
        case "tool_use":
            print(f"Tool call: {block.name}({block.input})")
        case "text":
            print(f"Response: {block.text}")
```

`block.thinking` holds the thinking, `block.name` and `block.input` describe the tool call, and `block.text` is the reply. Position is unreliable because adaptive thinking can skip thinking entirely. On Claude 4.7 and later models, `block.thinking` is empty by default unless you set `display` to `"summarized"`.